**Q: We've enabled Chat and Cowork unified for our Claude Enterprise organization. The old Cowork toggle is redundant now, so I can switch it off today, right?**

Check with your members first. If they have earlier Cowork tasks that ran on their own computers, keep Cowork on for both their roles and the organization for as long as they need those tasks. When Cowork is off for a member's role or for the organization, those tasks open read-only, and scheduled tasks on that member's computer stop.

Those local tasks depend on Cowork itself. They don't need the separate Cowork in the cloud setting.